**Where does a workspace's Sealed Safety Data go in the gap between saving the bucket setting and the change kicking in? Ours are a mix: some on Legacy ZDR, some not.**

In general, it might go to Anthropic-managed storage. Until a workspace's change to customer-owned storage under Enterprise Frontier Safeguards (EFS, in beta) takes effect, new objects might not appear under `slab/` or `safeguards-data/slab/` in your bucket. This is expected even when setup succeeded.

Claude Platform has one exception: an existing workspace on Legacy Zero Data Retention (ZDR) that gets its first bucket. Until the change takes effect, Anthropic retains no more of that workspace's data than it did on Legacy ZDR. The exception requires an existing workspace, on Legacy ZDR, receiving its first bucket.